Why does the Rust line that saves a Claude-created file contain `.await?` two times? Fetching and writing are separate operations in the Anthropic Rust SDK's Files API, and either one may return an error. The fetch takes the file's ID, and the write takes a local path, replacing whatever is there, so the developer should choose that path and not reuse the file's name. The fetch is `client.files().download(file_id)` and the write is `.save_to(path)`:

```rust
client.files().download(file_id).await?.save_to(path).await?
```